**Decision guide: matching an application to Anthropic's March 13, 2025 API features**

Anthropic's token-saving updates for Claude 3.7 Sonnet, announced on March 13, 2025, suited different kinds of application.

**Does the application need a lot of context and high throughput at once?**
The relevant feature was prompt caching, which reuses stored context between calls, combined with cache-aware limits on Input Tokens Per Minute (ITPM). Anthropic said these limits made Claude 3.7 Sonnet particularly powerful for such workloads. Its examples were customer support systems drawing on detailed product documentation, coding assistants referencing extensive codebases, and document analysis platforms holding large knowledge bases in context. One early user was Cognition, the applied AI lab that makes Devin, a collaborative AI teammate for engineering teams. Co-founder and CEO Scott Wu said caching let Cognition supply more codebase context for higher quality results at lower cost and latency. He also said cache-aware ITPM limits helped the company increase throughput and get more from its existing rate limits.

**Does Claude need to call the developer's own functions?**
Tool use covers this case. A developer equips Claude with custom client-side tools and functions, for example to pull structured data out of unstructured text or to automate simple tasks via APIs. The release added a token-efficient way for Claude 3.7 Sonnet to make these calls, in beta.

**Do users work on documents together with Claude?**
Anthropic designed the new `text_editor` tool for this kind of collaboration. With it, Claude changes specific portions of text within source code, documents or research reports. By Anthropic's account, these targeted edits use fewer tokens, reduce latency and improve accuracy.